**Private MCP servers in claude.ai: what an MCP tunnel is and who can have one**

A Model Context Protocol (MCP) server that runs inside a company network is private to that network. In Claude Enterprise, an MCP tunnel lets an organization register such a server as a custom connector, after which the organization's members can use it from claude.ai.

The scope of this kind of tunnel is claude.ai. A team that also wants to call the same private server from the Messages API or from Claude Managed Agents has to set up a second, separate MCP tunnel on Claude Platform.

Two conditions decide whether an organization can have tunnels in claude.ai at all. It must be on the Claude Enterprise plan, and it must not be under one of the compliance configurations that exclude tunnels. Meeting both conditions does not switch the feature on. Anthropic enables MCP tunnels one organization at a time, and claude.ai offers no setting through which any member can enable them.

Access comes through a single channel, a request to the organization's Anthropic account team. The request should carry the organization ID, which is shown under **Organization settings > Organization and access**. Once access is granted, **Tunnels** appears in **Organization settings** for Owners. In this context an Owner is a member who holds either the Owner role or the Primary Owner role.